**How do I check whether a Claude model lets me turn thinking off?**

*New here. I'd like to switch thinking off where possible, but I don't know which models allow it. Is there a way to look it up?*

Yes, ask the Models API. Since October 5, 2026, `GET /v1/models` and `GET /v1/models/{model_id}` on the Claude API include `capabilities.thinking.types.disabled`. That field reports whether a model accepts the request setting that turns thinking off:

```
thinking: {type: "disabled"}
```

Look at the field for your model before you send the setting. The check matters because support differs by model: Claude Opus 5.5, for example, returns a 400 error for `disabled`.